**Q: Writing a parser. What's the top-level response shape when listing user profiles in the Claude API?**

There are two fields. The beta List User Profiles endpoint, `GET /v1/user_profiles`, returns `data`, an array of `BetaUserProfile` objects holding the user profiles on the current page, and `next_page`, a cursor string for the next page. `next_page` is `null` when there are no more results, so type it as a nullable string.

An abbreviated response looks like this:

```json
{
  "data": [
    {
      "id": "uprof_011CZkZCu8hGbp5mYRQgUmz9",
      "type": "user_profile"
    }
  ],
  "next_page": "page_MjAyNS0wNS0xNFQwMDowMDowMFo="
}
```

Your parser should accept an empty `data` array next to a non-null cursor, which can happen when the `enforcement_status[]` filter is set.